To see which Google Drive integrations have been disabled for an organization, query the Claude Compliance API's list of activities with `GET /v1/compliance/activities`. Each disabling is recorded with the `integration_id` of the affected integration. If the Drive folder that it had been connected to is known, the record gives that folder's identifier in `folder_id`. Otherwise the field may be absent or null. The type name uses the word "deleted" for this disabling event: `claude_gdrive_integration_deleted`.